The MAIA connector for Claude lets users save notes and reusable skills, which MAIA then uses in later projects. MAIA is a geospatial research engine that builds answers about places in the United States as projects with a map and a table. Among the connector's tools are `save_to_maia_memory`, `save_skill` and `list_skills`.